Arjun uses `opusplan` in Claude Code and assumes that Opus is the model doing the planning. Deep into a very long conversation about restructuring a monorepo, he wonders whether that assumption still holds, and he has had no easy signal either way.

Claude Code 2.1.361 (January 6, 2027) added a notice that appears when `opusplan` plans with Sonnet. The release named two situations in which `opusplan` does so:

- in conversations past 200K tokens;
- where Opus isn't allowed.

When the notice shows up, Arjun can work out which case applies. His conversation has grown past 200K tokens, so length explains it. A colleague who sees the same notice in a short conversation should look at the other condition, that Opus isn't allowed where she is working.